**`actor.groups` in Inference hooks frames**

`actor.groups` tells an AI security server which groups the requesting user is in. That server is the HTTPS service Anthropic calls for allow or deny verdicts under Inference hooks, a feature available only to Claude Enterprise organizations. The field covers groups created in claude.ai as well as groups provisioned by the organization's identity provider. When it is a list of objects, each object gives the `name` of one group. An empty list means the user is in no groups.

```json
"actor": {
  "type": "user",
  "id": "user_01AbCdEfGhIjKlMnOpQrStUv",
  "email_address": "alice@example.com",
  "groups": [{ "name": "Finance" }]
}
```